The **Mode** dropdown under **Failure handling** in Inference hooks (Claude Enterprise) decides what occurs while your AI security server is unreachable or its verdicts time out. On the first save of an endpoint it is set to **Allow the request**, which lets requests reach the model uninspected during such failures, and the prompt verdict timeout starts at 5,000ms. The two save differently. Picking an option in **Mode** stores it on selection, whereas a new timeout value is stored when you click **Save changes**.